Building a dashboard for her fintech team, Noor notices that lines for individual Claude Code cloud sessions appear and later vanish from her host's metrics endpoint. She suspects a scraping bug.

This is designed behavior of a Claude Code self-hosted runner, the process that executes sessions on her hosts (public beta on Team and Enterprise plans). Her runner has `--capacity` above one and passes session-child metrics through, enabled by `OTEL_METRICS_EXPORTER=prometheus` on the host and `CLAUDE_CODE_ENABLE_TELEMETRY=1` in the session's environment.

In that mode the runner rewrites each child process's exporter so that it pushes over OTLP to a loopback-only receiver on the health port. It tags every series with `session_id` and `client_platform` labels, which Noor can use to tell sessions and clients apart. When a session ends, the runner evicts that session's series from `/metrics`, which explains the disappearing lines.